**Promoting and demoting channel administrators in Zoom Team Chat**

Making channel members into administrators through the Zoom Team Chat API is a POST, with operation ID `promoteChannelMembersAsAdmin`. Demoting administrators in a batch is a DELETE, `batchDemoteChannelAdministrators`, and seeing who currently administers the channel is a GET, `listChannelAdministrators`. The Zoom plugin's endpoint inventory in anthropics/knowledge-work-plugins puts all three under the Chat Channels (Account-level) tag, on this path:

```
/chat/users/{userId}/channels/{channelId}/admins
```